**My values file now names the `runc` class. Which Helm command rolls that out for self-hosted Claude Managed Agents, and is it different on a fresh cluster?**

For an existing install, change to the top directory of the archive for your server's release and run:

```bash
helm upgrade cma kubernetes/chart --namespace cma -f cma-values.yaml --wait
```

On a first install, timing matters. Follow the stack installation until you have saved `cma-values.yaml`, the sandbox values file, and stop before the last `helm install`. Set up `runc`, the standard container runtime, at that point, then run the same command with `install` in place of `upgrade`:

```bash
helm install cma kubernetes/chart --namespace cma -f cma-values.yaml --wait
```